A half-finished spreadsheet sits on the screen of an engineer at a subtitle-editing company. He has been sorting each Claude feature into two categories to prepare a customer rollout. Rereading the assignment, he sees that it concerns the arrangement in which data isn't retained, not enterprise safeguards.

He has started in the wrong place. The requirements for promptable and non-promptable offerings apply when you offer Enterprise Frontier Safeguards (EFS) to your own customers, known as end customers. They cover whom each kind of offering can serve with EFS, how many user profiles it needs, and the external organization.

For zero data retention (ZDR), the first step is different: check which end customers are eligible. The engineer should set the feature list aside and begin with the customer list, checking the eligibility of each studio that is to get ZDR.